**Channel instructions and corrections in Claude Tag**

Channel instructions and corrections are the means by which people shape Claude in a public channel with Claude Tag. Claude has access to the team's tools there, and anyone in the channel can influence how it works, not only the person who made the request. If a colleague replies in the thread with a correction, Claude takes it. A direct message (DM) with Claude cannot do this.